**My prefilled text is missing from the response**

*On Claude Opus 4.5, I ended `messages` with an assistant message reading `The answer is (`, and the response just says `C`. Did the API drop my text?*

Nothing was dropped. An `assistant` message placed last in `messages` is a prefill, and Claude Opus 4.5 continues from where it ends. The Messages API returns only that continuation in the response's `text` field and doesn't repeat the words that you supplied.

Assembling the complete text is your application's job. Join the prefill and the `text` value in code: `The answer is (` followed by `C` gives `The answer is (C`.

This applies where prefills are accepted, which means Claude 4.5 and earlier models that aren't retired on your platform. Other models return a 400 error for a prefill.